A plugin author, Yuki, has her Claude Code plugin build a search index that takes a long time to generate. She saved it beside the plugin's own files, and each new version starts without it.

The right home for the index is the plugin's persistent directory, `data/<plugin-id>/` under the plugins root (`~/.claude/plugins` unless `CLAUDE_CODE_PLUGIN_CACHE_DIR` is set). It is named from the plugin ID, created on first use, and kept across updates. Yuki reaches it through `${CLAUDE_PLUGIN_DATA}`. The location she used before, `${CLAUDE_PLUGIN_ROOT}`, points at a per-version directory whose path changes with every version.

Persistence ends at removal: by default, Claude Code deletes the data directory when someone uninstalls the plugin's only remaining installation. The `--keep-data` option for uninstalling is one of the cases in which the directory is kept.